Raising a proxy's idle timeout, or bypassing the proxy and reaching the server directly, addresses one particular failure: a network error landing where the research brief should have been, after the acknowledgment already came through. The likely cause is an intermediary between browser and server closing the long-lived response. Server-side, the turn still runs to completion, so picking the chat again in the sidebar displays the result. This symptom is listed in the debugging table of the Chat SDK × Claude Managed Agents quickstart.